**Claude tries to delegate and has no default helper**

Ingrid, an automation engineer, runs Claude Code unattended in a nightly job. The log shows Claude attempting to hand off part of the work and failing:

```text
subagent_type is required: the general-purpose agent is not available in this session. Available agents: ...
```

Claude called the Agent tool, which launches subagents, without a `subagent_type` naming the one to use. The session had no general-purpose subagent to fall back on. Claude Code ends up in that state in two setups:

- `CLAUDE_AGENT_SDK_DISABLE_BUILTIN_AGENTS=1` is set in non-interactive mode, which removes every built-in subagent.
- The session's main-thread agent has a `tools: Agent(...)` allowlist that leaves out `general-purpose`.

Ingrid checks her job's environment and finds the variable set, and since the job runs in non-interactive mode, the first setup explains her error.